**Wine labels that carry no year**

A cellar-tracking app turns label text into JSON records, and non-vintage bottles have no year to record. The developer's schema marks the field as allowed to be blank like this:

```json
{ "type": "integer", "nullable": true }
```

For Claude Sonnet 5.6, that has to change. `nullable` isn't part of JSON Schema, and with structured outputs or strict tools (the two features that hold output to a schema), most keywords from outside JSON Schema return a 400 error. The replacement is an `anyOf` with two branches, the original schema and the null type:

```json
{ "anyOf": [{ "type": "integer" }, { "type": "null" }] }
```

Other nonstandard keywords should be removed as well. The null branch has to be in the schema, since asking for `null` in the prompt isn't enough.